Compaction on demand is a beta feature that summarizes a Claude conversation. On Amazon Bedrock's `bedrock-runtime` endpoint it is requested through the InvokeModel API by pairing the beta name `compact-2026-09-04` with the parameter `compaction={"type": "summarize"}`, as in this Anthropic Python SDK call to Claude Opus 4.6.

```python
from anthropic import AnthropicBedrock

client = AnthropicBedrock(aws_region="us-west-2")

response = client.beta.messages.create(
    model="global.anthropic.claude-opus-4-6-v1",
    max_tokens=16000,
    betas=["compact-2026-09-04"],
    messages=[
        {"role": "user", "content": "List the main tables for a library app."},
        {"role": "assistant", "content": "Book, Member, and Loan."},
        {"role": "user", "content": "Now suggest columns for Loan."},
    ],
    compaction={"type": "summarize"},
)
print(f"Stop reason: {response.stop_reason}")
```

Install the SDK with `pip install -U "anthropic[bedrock]<2"`, since models numbered 4.6 or lower don't support API version `2026-10-21` on Bedrock.